**If we set `disableDesktopLocalSessions`, I assume that shuts down all Code sessions in the desktop app? Some of our developers still need to work on remote hosts.**

It doesn't go that far. The Claude Code setting `disableDesktopLocalSessions` turns off the Desktop Code sessions that run on the device itself. SSH sessions to other hosts remain available, and so do cloud sessions, so your developers who work on remote hosts keep that route.

The key works only in managed settings, meaning the settings your organization deploys. It can't go in user settings (`~/.claude/settings.json`), project settings (`.claude/settings.json`) or local settings (`.claude/settings.local.json`).